A developer adapting a Word report generator for her firm wants the passage on how a target fits the buyer to stand out, and she considers a colored bar down its left edge. The Corp Dev (Corporate Development) template of the S&P Global plugin's tear-sheet skill forbids that choice. Left-border accents are not to be applied because they render inconsistently in docx-js.

The template treats Strategic Fit Analysis as the centerpiece and sets it apart by other means. Its text is bumped to 9.5pt (`size: 19`), slightly larger than standard body text, so that the section looks like the most important content on the page. Its bullets are the standard indented block-style bullets from the skill's global style config, with a 360 DXA left indent.